**Looking closely at small page details with the Claude browser toolset**

Small icons, buttons or text can be examined through a cropped, scaled-up screenshot of one part of the viewport in the Claude Messages API browser toolset. The area is given as four numbers, [x0, y0, x1, y1], no more and no fewer, using the viewport-pixel coordinates that a full screenshot uses. Those numbers go in the `region` field of the action named `zoom`.

```
BrowserZoomInput
  region: array of number   (minItems: 4, maxItems: 4)
  tab_id: optional string or null
```